Seven MCP (Model Context Protocol) tools appear on one AI-agent security plugin's page in the Claude plugin marketplace. Four of them share the registry prefix: `registry_lookup`, `registry_attest`, `registry_revoke` and `registry_list`. Two are action scanner tools, `action_scanner_decide` and `action_scanner_simulate_web3`, and the remaining one is `skill_scanner_scan`. Together they make up the tool list of GoPlus AgentGuard.